**The `@Claude` mention went through but Claude stayed silent**

When a Slack message mentioning `@Claude` posts without trouble and no reply arrives, the channel needs Claude Tag (Claude in Slack) turned on. The request goes to the admin of the Claude organization, along with the setup guide. That is a separate role from the Slack admin, who is the person to ask when the Claude app is not installed in the workspace and **Claude** does not appear with an **APP** badge.